**Tidying old messages can break the next request**

An agent loop might prune or reword old entries in `messages` before calling the Claude API again. With Claude Fable 5.1, changing an earlier turn invalidates the thinking blocks that follow it. If requests start failing with the text below, look for code that modifies past turns:

```text
bound to a different conversation
```

The fix is to leave everything already sent untouched and only add new turns after it, a practice called keeping the conversation history append-only.